**Placing a file according to who controls it**

Who controls a file, and whether the user expects Claude to follow it, determines where its text can go in a Claude API conversation. If the user expects Claude to follow the file, a user message is an acceptable home. If it is an instruction file that nobody but you, the operator, controls, it can be loaded a single time, with each later revision added as a new entry. The place for that file is a system message (`role: "system"`), on Claude models that accept one.